**Who secures the hosted MCP Registry**

Keeping the hosted Registry service of the Model Context Protocol (MCP) running and secure is the job of the Registry Working Group. That group and the Server Card Working Group deal with discovery metadata, provenance and server identity, which overlap with questions of admission and supply chain. Those questions are concerns of the MCP Security Interest Group, which supplies threat input on publishing and provenance but has Registry operation outside its scope.